# Element references in browser use

An element reference is a short label, such as `ref_4`, that identifies one element on a webpage. References appear in the output of `read_page`, a member tool in Claude's browser use toolset (`browser_toolset_20260801`).

Browser use gives Claude two ways to work with a page. One is visual: screenshots and viewport coordinates. The other is structural: the accessibility tree, elements, forms, and tabs. References belong to the structural side.

They are produced by the executor, the part of the application that drives the browser and builds tool results. When Claude calls `read_page`, for example with the input `{"filter": "interactive"}`, the executor answers with text in which each element is tagged:

```json
{
  "type": "tool_result",
  "tool_use_id": "toolu_01UvHU5cDyTZ2vXKf5wCkPqR",
  "toolset_name": "browser",
  "content": [
    {
      "type": "text",
      "text": "link \"Getting started\" [ref_2]\ntextbox \"Search docs\" [ref_3]\nbutton \"Search\" [ref_4]"
    }
  ]
}
```

In this example, each line gives the kind of element, its label in quotes, and its reference.

A `read_page` call may share a turn with other calls, such as a `navigate` that comes before it. Every `tool_use` block in the turn needs its own `tool_result`. The application can return all of them in one `user` message, where `tool_use_id` ties each result to its call.

Once the results arrive, Claude holds references that it can act on in its next turn. It can click `ref_2` to follow the "Getting started" link, and no screenshot is needed to locate the link beforehand.